Carla's inventory agent queries a warehouse database dozens of times per session. Only the last few lookups matter, and she wants cleanup to start once the prompt gets large.

The `clear_tool_uses_20250919` edit, placed in the `context_management` parameter of the beta Messages API, has two settings for this. `trigger` is the condition that fires the edit, and `keep` is the number of tool uses to retain in the conversation:

```json
"context_management": {
  "edits": [{
    "type": "clear_tool_uses_20250919",
    "trigger": {"type": "input_tokens", "value": 60000},
    "keep": {"type": "tool_uses", "value": 4}
  }]
}
```

An `input_tokens` trigger needs a value of at least 1. If Carla preferred to count calls instead of tokens, she could use a trigger of type `tool_uses` with its own `value`. The `keep` setting always has `type: "tool_uses"`.